`/mnt/memory/` is where the SDK worker (`EnvironmentWorker` in Python, TypeScript or Go) keeps the local working copy of a session's memory stores in a Claude Managed Agents self-hosted sandbox. The worker deletes this copy on teardown. A worker that is killed never completes that cleanup and leaves the copy behind on your filesystem. The store itself is hosted by Anthropic, separately from the local files.